Keeping credential files and secret environment variables out of reach of sandboxed commands became configurable in Claude Code on June 23, 2026, with release 2.1.187. A user who wants commands running inside the Claude Code sandbox to be blocked from reading either of those does it through a setting added in that release, called `sandbox.credentials`.